**One laptop ignores the updated server list**

A university systems administrator added a research cluster to the list of servers that Claude Desktop may reach. Most staff now connect, but one professor's laptop still reports "Your organization doesn't allow this SSH connection". The administrator has reread the entry several times and finds no mistake.

The laptop may not be using the list that she edited. In Claude Desktop SSH remote sessions, the permitted hosts come from the `sshHostAllowlist` setting. When a device isn't using the allowlist that an administrator expects, there are two things to check:

- Which configuration source supplies `sshHostAllowlist` to that device.
- Whether the device moved to an admin console organization.

The error card's details also help. They say whether the device's allowlist is unset, is empty, or lacks an entry for the host or one of its jump hosts.